**Scope checks for client credentials tokens in MCP**

The scope check is a required step for any Model Context Protocol (MCP) server that accepts tokens under the OAuth Client Credentials extension (`io.modelcontextprotocol/oauth-client-credentials`), which authenticates automated clients without user interaction. The server must ensure that the token includes the scopes required for the operation being requested. This comes in addition to validating the access token and its audience on each request, so a valid token alone does not satisfy the server's obligations.